Two Docker Compose services normally need to learn the forward proxy's address in an MCP tunnel for Claude Enterprise, or just one if `setup` was deleted so that you could use your own server certificate. When `setup` is still in `docker-compose.yaml`, it needs a new `environment` key, whereas `tunnel-client` comes with one. Under that key, each service gets an `HTTPS_PROXY` line such as:

```yaml
HTTPS_PROXY: http://proxy.example.corp:3128
```